**Q: The Zoom plugin's two native multi-platform use cases cover the same platforms, don't they? I remember Android, iOS, macOS and Unity for both.**

They share three platforms and differ on the fourth. In the `zoom-general` skill of the partner-built Zoom plugin, in Anthropic's knowledge-work-plugins repository, Native Meeting SDK Multi-Platform Delivery aligns Android, iOS, macOS and Unreal implementations, using `zoom-meeting-sdk` plus platform skills. Native Video SDK Multi-Platform Delivery aligns Android, iOS, macOS and Unity implementations, using `zoom-video-sdk` plus platform skills. So Unreal appears on the Meeting SDK list and Unity on the Video SDK list. Both use cases put the implementations under one auth/version strategy.